A documentation engineer is building a Ruby bot that edits Markdown files, runs small snippets and reads web pages. Sample code she collected uses dated tool names, and she needs to know which library release supports each one.

The Anthropic Ruby SDK (anthropic-sdk-ruby) added these tools across four 2025 releases:

- `text_editor_20250429` came in version 1.2.0 (2025-07-18).
- `text_editor_20250728` came in version 1.4.0 (2025-08-05).
- The code-execution-2025-08-26 tool came in version 1.8.0 (2025-09-02), together with input schemas.
- `web_fetch_20250910` came in version 1.9.0 (2025-09-10).

The text editor has two dated versions here, and the newer one needs 1.4.0. Because her bot edits, runs code and fetches pages, 1.9.0 is the earliest release that includes all of these tools.